**Servers in the same namespace as the MCP tunnel release never need listing in the egress policy, correct?**

That holds only while the list is empty. In the Claude Enterprise MCP tunnel Helm chart, you limit the tunnel pods' egress with `networkPolicy.egress.enabled: true`. An empty `networkPolicy.egress.mcpServers` list then allows all pods in the release's namespace.

The first entry you add ends that default. From that point, list every MCP server that you route to, including the ones in the release's own namespace.

One more condition applies to the whole feature: your cluster's network plugin must enforce NetworkPolicy. If it doesn't, the policy has no effect, whatever the values say.